**`trigger` and `keep` in `clear_tool_uses_20250919`**

The `clear_tool_uses_20250919` edit, placed in `context_management.edits` of a beta Messages API request, has an optional `trigger` that sets the condition for firing. Its type is `input_tokens`, with a `value` of at least 1, or `tool_uses`, with a numeric `value`. The optional `keep` object, of `type: "tool_uses"`, gives the number of tool uses to retain in the conversation. The numbers below are examples.

```json
{
  "type": "clear_tool_uses_20250919",
  "trigger": {"type": "input_tokens", "value": 50000},
  "keep": {"type": "tool_uses", "value": 5}
}
```